The eval variant scored after a fold should match the system that would actually be kept. To get that, the subagent's route and the router rules mentioning it are deleted up front, while its code and prompt sit unused in the repo until the person decides to keep the change. A system prompt that grows at this stage signals content that likely belongs in the skill, since it is expected to shrink. Anthropic's single-agent-loop-kit lays out this wiring in its fold step.